**Q: New to this, sorry if it's obvious. How can I tell how many jobs my workers have grabbed but not confirmed yet? I'm using environments in the Claude API.**

Call the beta Get Queue Statistics endpoint, `GET /v1/environments/{environment_id}/work/stats`, and read the `pending` field of the `BetaSelfHostedWorkQueueStats` object it returns. That number covers work items being processed, which the API defines as items that have been polled but not acknowledged. Its default is 0.

The name can mislead people who expect "pending" to mean "waiting in line". Work items that are still waiting to be picked up are counted under a different field, `depth`, in the same response.